**Server `version` and package `version` for local MCP servers**

The top-level `version` in `server.json` should align with the underlying package version when the Model Context Protocol (MCP) server is a local one. This best practice for the MCP Registry (in preview) exists to prevent confusion. Both fields below are `1.2.3`:

```json
{
  "version": "1.2.3",
  "packages": [
    {
      "registryType": "npm",
      "identifier": "@my-username/my-server",
      "version": "1.2.3",
      "transport": {
        "type": "stdio"
      }
    }
  ]
}
```